**`programs.efs.status` alongside an inactive feature**

`programs.efs.status` can remain `active` while one of the customer's Enterprise Frontier Safeguards (EFS) features turns `inactive`. In the C# and Go SDKs the field is `Programs.Efs.Status`. A Claude Platform user profile could therefore return a `programs.efs` value like this:

```json
{
  "status": "active",
  "features": {
    "data_retention_exemption": { "status": "active" },
    "cmek": { "status": "active" },
    "storage": { "status": "inactive" },
    "human_review_exemption": { "status": "active" }
  }
}
```

The top-level value describes the customer's overall EFS status and does not confirm that every feature is available.